**Which federation rules an OAuth token can manage**

Callers using an OAuth token with the Claude API can manage workload identity federation rules that grant `workspace:developer` or `workspace:inference`, and can switch a rule to either value. Working with any other scope, `org:admin` being one example, may call for a Console session instead. The field at stake is `oauth_scope`, the space-separated list of scopes placed on minted tokens, which is set through Update Federation Rule at `POST /v1/organizations/federation_rules/{federation_rule_id}`.